A site reliability engineer likes the idea of keeping an AI model on read-only copies with a cost check in front, but she doubts that anyone has run it beyond a handful of databases. Capitec has, according to Anthropic's customer case study. At the South African bank, Claude queries read replicas rather than systems that write data, and a proxy estimates each query's cost and rejects those that are too expensive. That set-up protects 600 production Amazon Aurora PostgreSQL databases. Andrew Baker, Capitec's Group CIO, described the result this way: "It can't drop tables, it can't delete, it can do nothing, and it cannot shock our ecosystem." He added, "We've never had an incident caused by AI to date." That record is Baker's claim as of the case study.